Since the procurement archive grew, Leila's supplier-contract assistant has been ranking near-matches too high. It also redoes the same work whenever colleagues repeat a common question.

Her assistant ranks documents by their summaries before Claude answers, which the Claude Cookbook guide "Summarization with Claude" calls summarization RAG (retrieval-augmented generation). The guide lists three best practices, and each one applies here.

First, experiment with different summary lengths to find a balance between being concise and being informative. Second, consider several rounds of reranking, meaning further passes that refine the top results; this gives more precise results, especially with larger document sets like hers. Third, cache the summaries and the initial rankings, which improves performance when a query comes up again. For Leila, reranking addresses the near-matches and caching addresses the repeated questions.